Removing the `efs_edc_20261119` mark from a Claude Platform user profile clears an end customer's zero data retention (ZDR) eligibility mark, but it doesn't stop their requests from being sent with ZDR. That step is yours, and it comes first: stop sending the end customer's requests with ZDR, then update the profile to remove the mark. The update uses the `platform-efs-attestation-2026-11-05` beta, the same one used for marking.